The references/ directory of a Claude Code plugin skill holds material that is loaded as needed. According to the skill-development skill in Anthropic's plugin-dev plugin, it should contain detailed patterns and advanced techniques, comprehensive API documentation, migration guides, edge cases and troubleshooting, and extensive examples and walkthroughs. Each reference file can be large, at 2,000-5,000+ words.